`getValidToken(userId)` is a helper in the Zoom plugin's Express.js OAuth example, in Anthropic's knowledge-work-plugins repository, that returns a usable access token for a user. It loads the stored tokens and tests whether they have expired or will within one minute. If so, it POSTs a `refresh_token` grant to `https://zoom.us/oauth/token` with Basic client credentials, saves the new access token and the returned refresh token, and returns the new access token. Otherwise it returns the stored one.

```javascript
const tokens = await getStoredTokens(userId);

// Check if token is expired (with 1 min buffer)
if (tokens.expiresAt < Date.now() + 60000) {
```